**Logging specification for calls that use `fallbacks`**

This specification covers a multi-turn assistant on the Claude API that runs `claude-sonnet-5-5` with server-side fallback, the beta feature that lets the API retry a refused request on a different model. Each record below exists to answer one debugging question.

| Record | Question it answers |
|---|---|
| `usage.iterations` | Which models ran, and in what order? |
| `fallback` blocks | What was the category of each refusal? |
| Request ID and `stop_details` | What do we send to support? |
| Betas sent on the request | Was `server-side-fallback-2026-07-01` present on this turn? |
| Full text of any 400 error | Which part of the request does it point to? |

**Attempts and reasons.** Store the first two records side by side. The iteration list gives the sequence of models and the blocks give the refusal categories, and debugging a response takes both.

**Support material.** A request for help should contain the call's request ID along with the response's `stop_details`, so capture the pair when the response arrives.

**Betas per turn.** A conversation whose history contains a `fallback` block needs the `server-side-fallback` beta on all its later requests. A turn that omits it fails with this 400 `invalid_request_error`:

```text
messages.{i}.content.{j}: Input tag 'fallback' found using 'type' does not match any of the expected tags: {tags}
```

**Error text.** Keep the prefix untruncated. The path `messages.{i}.content.{j}` locates the `fallback` block in the history. When this error shows up, compare the logged betas across turns, restore the beta on the failing request, and confirm that every other request of the conversation sends it too.